**Q: Does the DevExpress Office & PDF File API plugin connect to any outside host? If so, which?**

Yes. The plugin includes a component named Dxdocs, and its Claude marketplace listing says that Dxdocs connects to api.devexpress.com. On the listing, Dxdocs is the first item under "What's included" and is set apart from the skills that follow it, whose names begin with devexpress-office-file-api-, as in devexpress-office-file-api-barcode and devexpress-office-file-api-excel-export. The Dxdocs entry consists of the component's name and the words "Connects to api.devexpress.com".